**Can I ask Anthropic to delete my personal data from training?**

*What rights do I have if I think my personal information is in Claude's training data? Can I see it or get it removed?*

Anthropic's Privacy Policy sets out your rights over your personal data, and they extend to its training activities. You can request a copy of your personal data, object to Anthropic's processing of it, or ask for it to be deleted. Anthropic says it makes every effort to respond to such requests, with two cautions: these rights are limited, and acting on requests that concern the training dataset involves a complex process. Anthropic's Trust Center and Privacy Policy explain more, including how to contact the company about a privacy topic.